Two pieces of writing close out the work of adding a breakout (a use-case agent exercise) to the Claude Agent SDK workshop repo, anthropics/agent-sdk-workshop, which uses the Python SDK. First the author explains what the scenario is, supplies prompts to test with, and points out "what to tinker with". That material goes in the breakout's own README. Afterwards the new breakout gets an entry alongside the others, in the table kept in `02-breakouts/README.md`.